**Worked example: planning a feature with the Twilio plugin for Claude**

Suppose a developer is planning an app that verifies new users, sends them text messages and answers their phone calls with a voice AI agent. The developer has added the Twilio plugin from the Claude marketplace. Its listing says that Claude finds the right API, parameters and code samples across 1,800+ Twilio endpoints, and the plugin supplies two tools, `twilio__search` and `twilio__retrieve`.

**Step 1: verification.** The developer asks, "How do I verify users with OTP?" Verifying with an OTP, or one-time password, is one of the topics users can bring to the plugin.

**Step 2: messaging.** Next comes a question on how to send SMS. The same kind of question can be asked for the other channels the plugin covers, which are WhatsApp, RCS and Twilio Email.

**Step 3: registration.** The developer then asks how to register for A2P 10DLC and for toll-free messaging. Both registrations fall within the plugin's scope.

**Step 4: voice.** For the phone line there are two questions, one on making and receiving calls and one on building a voice AI agent.

**Step 5: other Twilio topics.** If the project later involves phone numbers, Lookup, Flex, TaskRouter or Studio, the developer can keep using the same plugin, since it covers those five subjects too.

At each step, what the listing says Claude finds is the same three things: the API that fits, its parameters and code samples.